**Which memory tool commands can be abused for directory traversal?**

All of them, because each one carries a path. With Claude's memory tool, your application runs the file operations that Claude requests, and a malicious value such as `/memories/../../secrets.env` climbs out of `/memories` to files it should never reach. That is a directory traversal attack.

Your handler must validate every path in every command: `view`, `create`, `str_replace`, `insert`, `delete` and `rename`. Note that `rename` has two paths, and both need the check:

```json
{
  "command": "rename",
  "old_path": "/memories/draft.txt",
  "new_path": "/memories/final.txt"
}
```

A handler that guards only the commands that look dangerous leaves the remaining ones open as a way out of the directory.